The media-erasure role can permanently delete object versions under `media/` in a customer-owned Amazon S3 bucket for Enterprise Frontier Safeguards (EFS, beta). The transcripts and review roles have a similar power over Transcripts, Safety Cases, summaries, and Safety Notices, though not over your team's responses. Only `slab/` is covered by `NobodyHardDeletesSlabVersions`, the bucket policy statement that denies `s3:DeleteObjectVersion` to everyone, and the policy has nothing comparable for any other prefix.